**Brand discovery in the Brand Voice plugin**

Brand Voice is a Tribe AI plugin for Claude Cowork, built as a Cowork launch partner. Its files are kept in the `partner-built/brand-voice` folder of the anthropics/knowledge-work-plugins repository on GitHub. One of its skills, discover-brand, handles brand discovery, the feature that a user runs with this slash command:

```
/brand-voice:discover-brand
```

The skill orchestrates autonomous discovery of brand materials across the enterprise platforms that a company has connected: Notion, Confluence, Google Drive, Box, Microsoft 365/SharePoint, Figma, Gong, Granola and Slack. It coordinates an agent with the same name, the discover-brand agent, which searches those platforms, triages what it finds and produces a structured discovery report with open questions.

The skill's description also lists the kinds of request that it should be used for. They include "discover brand materials", "find our style guide", "where are our brand docs", "audit brand content", "do we have a style guide", "discover brand voice" and "find brand assets".

Once launched, the agent works autonomously through a discovery algorithm of four phases. Broad Discovery comes first and runs parallel searches across platforms. Source Triage follows, and in it the agent categorizes and ranks the sources. In Deep Fetch, the third phase, the agent retrieves the top sources and extracts from them. The last phase, Discovery Report, produces the structured output along with its open questions.